A property manager's maintenance assistant used to file repair tickets. Today it only chats. The ticketing tools come from an MCP server on the company's internal network.

In self-hosted Claude Managed Agents, a session that can't reach an MCP server continues without that server's tools, which is why the conversation still works. To get the tools back:

1. Correct the connection or authentication failure. Since this MCP server is inside the network, check that the Managed Agents server is allowed to reach a private address.
2. Send the session a message. The server retries most failed MCP connections on each turn, so a new turn is the chance to reconnect.

"Most" has exceptions: some failures are never retried. If the ticketing tools remain absent after the message, start a new session, and after a `401` error give it a vault that holds the MCP server's credential.